**I assumed the deadline in the Claude Cookbook's `timed_stream()` is a hard guarantee on how long a call runs. Is it?**

Mostly, with one exception. This Python helper times a streamed Claude API request and accepts a `deadline`, a `time.perf_counter()` reading. It passes whatever time remains as the request's `timeout`:

```python
start = time.perf_counter()
if deadline is not None:
    if start >= deadline:
        raise TimeoutError
    request["timeout"] = deadline - start
```

Once the deadline arrives, the reply is cut off and `TimeoutError` is raised, with no retry. The exception is a connection that goes completely silent. Such a call can overrun the deadline, because it ends only after no data has arrived for as long as was left when the request was sent.